One wrong value in the code exchange can waste a customer's approval. Under Linked billing, in beta on Claude Platform, posting an incorrect redirect URI or PKCE verifier uses up the authorization code, and fixing the value afterward doesn't help: a new approval is required. The error you see is `invalid_grant`, which also covers expired codes and codes that were already used. When the exchange merely times out, resend that same code once more.